There is one test ticket that the founder of an IT help-desk assistant cares about above all: a tangled printer-driver problem from an early customer. Her home-made policy for trimming the Claude bill is simple. If the lower effort level solves that ticket, it ships; if not, it is dropped.

Both halves of the policy are unsound. At reduced effort, the set of failing eval cases changes from run to run, so the printer ticket can pass today and fail tomorrow under the same setting. A pass doesn't clear the cheaper effort level, and a failure doesn't condemn it.

In an eval-driven cost-reduction search, an effort cut is accepted or rejected on aggregate non-inferiority: the whole eval is run multiple times, and the combined result must be no worse than the current best configuration's. The printer ticket remains one case among many in that aggregate.